**A session on our self-hosted Claude Managed Agents server has said `pausing` for ages. Do I just keep waiting?**

No. Give it one minute. A session that still shows `pausing` after that needs its sandbox stopped by hand. The same goes for any sandbox you suspect is compromised, whatever its status. The reason is that compromised code is able to freeze its worker, so the pause never completes, while the code itself carries on running with the network access the sandbox has.

To do the manual stop on a self-hosted Claude Managed Agents server, you need two things: an administrator's credential, and a terminal configured the same way you would configure it for pausing an agent.